Hybrid custom UI in the Zoom Meeting SDK for Windows uses SDK rendering (`ICustomizedVideoContainer`) and raw frames (`IZoomSDKRenderer`) together. The Zoom plugin's Meeting SDK (Windows) skill lists its use cases: an SDK-rendered main meeting window with raw frames captured at the same time for recording with watermarks, a specific participant popped out into a custom-rendered window, and computer vision applied to one participant's feed while others show normally. Raw pixel access and custom filters or effects cover the selected users.